A product designer has just installed a memory plugin for Claude, but nothing seems connected. The memory tools she expected are not there, and she can't tell whether she skipped a step or something broke.

Within the Kemory Plugin, the `kemory-setup` skill covers both possibilities. Its first job is to get Kemory, the plugin's persistent memory, connected after the plugin has been installed. Its second job is diagnosis, and its description names three cases: the `kemory_*` tools are missing, the MCP server is unauthorised, or context injection is silent. The designer's symptom matches the first case, since the tools whose names begin with `kemory_` are absent. That makes `kemory-setup` the relevant skill for her, while the plugin's other skill, `kemory`, deals with using memory well.